At a university research office, Dmitri reviews suggested changes to the data catalog before they take effect, and he wonders whether an AI agent can put suggestions forward and help him work through the ones waiting. DataHub's MCP server, provided by the DataHub plugin in the Claude marketplace, has tools for proposals and for lifecycle stages:

```
list_pending_proposals
accept_or_reject_proposals
propose_create_glossary_term
propose_lifecycle_stage
list_lifecycle_stages
```

Two of these tools make proposals, one for creating a glossary term and one for a lifecycle stage. Two more handle proposals that exist: list_pending_proposals and accept_or_reject_proposals. The last, list_lifecycle_stages, lists the stages themselves. Dmitri adds the DataHub plugin to Claude from its listing on claude.com to make this set of tools available.